The lead-finder skill's Ideal Customer Profile guide, in Anthropic's Small Business plugin, uses an illustrative HVAC contractor to show why the profile is shown back to the owner. The profile names commercial property managers with 3+ buildings as the best customers, and the owner adds a cap on size, because those with more than about 15 buildings go to big regional firms. The guide says that correction is worth more than the entire enrichment step and only surfaces when the profile is shown back.